Python teams already working with AWS tooling do not have to adopt an Anthropic library to reach Claude on Amazon Bedrock. Anthropic's client SDKs do support Bedrock, but an AWS SDK can make the calls on its own. Developers should expect small differences from calling the Claude API directly, since going through Bedrock changes the call slightly. For Python, the AWS SDK in question is Boto3, and the install asks for version 1.28.59 or newer:

```bash
pip install "boto3>=1.28.59"
```